**Q: Am I right that the custom-connector skill in Claude for Manufacturing won't wire up a whole ERP, only the specific data we agreed we need?**

Yes. Step 7 of the skill, "Build scoped," tells Claude to build only the entities that Step 2 defined. Step 2 is where the need gets scoped, and the skill treats "Connect our ERP" as unbuildable while a single data flow is buildable. Its reasoning for staying narrow has three parts: a narrow connector is easier to secure, it is easier to reason about, and it is far less likely to break when the vendor ships an update.